**Q: We're a small team shipping our first agent. My understanding is that the entry-level recovery plan is a written rollback procedure, and that we also need to actually test it. Have I got that right?**

A: Yes. In Anthropic's "Zero Trust for AI agents" guide, the Foundation tier is the minimum viable security for smaller deployments or initial implementations, and its recovery capability is documented rollback procedures. There are three parts: document the steps to restore previous agent versions, test the rollback procedures periodically, and maintain previous versions so that restoration is rapid. Testing is part of the requirement because, as the guide warns, untested procedures fail when you need them most.